**Q: How do I find the weak points in my solution concept before building anything?**

Anthropic's guide "The Founder's Playbook: Building an AI-Native Startup" gives an exercise for this in its Idea stage chapter. Present the solution concept to Claude and ask it to identify the three assumptions your design depends on most heavily. Then follow up with two further questions: what would have to be true for each assumption to hold, and what the consequences are if any one of them doesn't. The exercise comes after you have validated the problem and before you build a lightweight prototype with Claude Code.